A company both builds an AI product and uses AI systems itself. Its governance counsel asks whether one internal review covers everything, and which duties attach to which role.

Section 6 of the default AI impact assessment (AIA) template in the aia-generation skill (ai-governance-legal plugin, repository anthropics/claude-for-legal) handles both questions. For each regime it asks whether a fundamental-rights impact assessment (FRIA) is required, such as under EU AI Act Art. 27 or a regime equivalent. If so, the FRIA is a separate deliverable that the AIA does not subsume.

When the company profile's `AI role` is `Both`, a split table is required, because most regimes impose materially different obligations on providers and deployers:

```markdown
| Obligation | As provider | As deployer |
|---|---|---|
| [specific obligation + pinpoint cite] | [what applies / does not apply] | [what applies / does not apply] |
```